**Call-now, fetch-later for more than tool calls in MCP**

Reading a resource with `resources/read`, getting a prompt with `prompts/get` or sending `sampling/createMessage` could each be augmented with task metadata just as a tool call could, and the same held for request types not yet defined. The goal was the greatest simplicity and flexibility for the Model Context Protocol, which a mechanism tied to tools or to particular methods would not give. This is the generic task primitive designed in SEP-1686 (Tasks, 2025-10-20), the historical record of experimental tasks in the `2025-11-25` specification, which does not track later changes to the protocol.